A roofer reads a draft that is accurate, short and polite, then stops at one expression he has never used in his life. He suspects that the prospect, who has met him, will notice it too.

The outreach-composer skill in Anthropic's small-business plugin guards against this with the fourth fast check of its Slop Test, a reference file Claude is told to apply to every outreach draft before the owner sees it. The check asks, "Is there a phrase here the owner has never used?" To answer it, Claude is told to compare the draft against the never-uses list in the shared voice profile. The file's reasoning is that "One foreign phrase undoes an otherwise good message," so a draft that passes the other checks can still fail on a single expression.